**An interruption notice showing up among status lines**

A status feed for Claude Fable 5.1 may end with `This part of the response was interrupted before it finished.` in place of a real note. The Claude API can place that exact text in the last block under `display: "summarized"` or `"updates"`, and leaves the block blank under `"omitted"`. It means the response hit `stop_sequence`, `max_tokens` or `model_context_window_exceeded` soon after a tool call or result, with Resumable Messages off. The block is a progress update (a beta `thinking` block) standing in for the unfinished work.